A pagination loop that stops on `has_more`, or that expects the oldest Agent Skill version at the top, was written for the beta of the Claude Skills API. The current API omits that flag and returns only `data` and `next_page`, lists the newest version first, and lets `limit` range from 1 to 1,000 (20 by default). Cursors do not carry over between the two shapes in either direction. Which shape you receive depends on whether the request sends the `skills-2025-10-02` header.